`HandleShareStart` is the method of the Zoom plugin's `ScreenShareManager` example (Zoom Video SDK, Windows) that runs on `ZoomVideoSDKShareStatus_Start`. For a remote user's share, it obtains the canvas from the share action, subscribes the main share window to it, and adds a tracking record only when the result is `ZoomVideoSDKErrors_Success`.

```cpp
IZoomVideoSDKCanvas* shareCanvas = action->getShareCanvas();
if (!shareCanvas) {
    return;
}
// aspect is chosen from the share type
ZoomVideoSDKErrors ret = shareCanvas->subscribeWithView(
    mainShareWindow_,
    aspect
);
if (ret == ZoomVideoSDKErrors_Success) {
    ShareSubscription sub = {action, user, type, true};
    activeSubscriptions_.push_back(sub);
}
```